Returning the sum of two numbers from a Java tool to Claude takes two steps under the Claude API Java SDK's tool runner, a beta helper that executes tool calls automatically. First the numeric value is converted to a string, since structured data such as numbers must be encoded as strings. Then the text is wrapped in the content type that the tool's lambda returns, using `BetaToolResultBlockParam.Content.ofString`. Below, `input` is the parsed tool input with numeric fields `a` and `b`.

```java
import com.anthropic.models.beta.messages.BetaToolResultBlockParam;

// lambda passed to BetaRunnableTool.of
input -> BetaToolResultBlockParam.Content.ofString(String.valueOf(input.a + input.b))
```